**`text_editor_20241022` versus `text_editor_20250124`**

*Two archived branches of ours differ only in the Claude text editor tool version: one has `text_editor_20241022`, the other `text_editor_20250124`. Could one do things that the other couldn't?*

Neither had a capability that the other lacked. These were the first two versions of the tool, and their capabilities were identical.

What separated them was the model each went with. `text_editor_20241022` was the initial release on October 22, 2024, alongside Claude Sonnet 3.5, which has since been retired. `text_editor_20250124` was optimized for Claude Sonnet 3.7, and its change log entry of March 13, 2025 marked the introduction of standalone documentation for the tool. The command set first changed with `text_editor_20250429` on April 29, 2025, which removed `undo_edit`.